**Q: `/clear` or `/compact` in Claude Code. Which one, when?**

It depends on whether you still need the conversation. `/clear` wipes the conversation history and starts fresh. Project memory, meaning the `CLAUDE.md` files that Claude reads at the start of a session, stays in place. `/reset` and `/new` are aliases for the same command.

`/compact` summarizes the conversation so far instead of wiping it, which frees up space in the context window (the total text the model can hold at once). It also accepts optional focus instructions:

```
/compact focus on the database migration
```

Choose `/compact` when you are continuing the same task and running short of context, and `/clear` when the earlier discussion is no longer needed.